# Sample notice to agent owners: please reply before we leave 0.14.0

*A platform team runs self-hosted Claude Managed Agents 0.14.0 in two places, a Kubernetes cluster and a Docker Compose host, and sends this message ahead of the upgrade to 0.20.0.*

Four changes depend on how you use the service, so we need answers from you.

**Do your agents use `web_search` or `web_fetch`?** Web tools are off by default in releases after 0.14.0, and we have to turn them on for agents to keep them. If we don't, an agent that names one of these tools and leaves it on is unable to start sessions. Any other agent simply no longer has the tools and sees no error.

**Did you pause a single session?** An individual pause from 0.14.0 doesn't hold the session after the upgrade, and it can run again. Keeping it stopped means pausing its agent beforehand. That halts all sessions of the same agent, so check what else the agent is doing first.

**On the Kubernetes cluster, do your agents leave processes running?** Releases after 0.15.0 end an idle sandbox, together with its processes, after about 5 minutes. If you rely on the longer period, we'll set `sandbox.idleTimeout` to the old default of `30m` in every sandbox values file.

**Do you connect to the Compose host from another machine?** After 0.14.0, port 8400 on Docker Compose listens on `127.0.0.1` only. If anyone needs remote access, we'll place a TLS proxy on the Docker host.